Parsing a Zoom Team Chat slash command is a job for the developer's own server, and client-side parsing should not be relied on. With the Chatbot API, the app's webhook gets the command text, and the app has to extract the arguments from it before replying with a message card. The advice to do this work server-side appears as a pitfall in the slash-commands example of the team-chat skill, which belongs to the partner-built Zoom plugin for Claude in `anthropics/knowledge-work-plugins`.